The DocSend connector for Claude supports a sales workflow built on Dropbox DocSend. With it, a user can ask Claude to create links for proposals and presentations and to manage prospect access. The connector also supports understanding how buyers are engaging and prioritizing next steps. Sales is one of four example workflows in its Claude marketplace listing.